Developers who build with the Elastic stack and want Claude to help can add a single package that combines skills, MCP servers and a telemetry mod. That package appears in the Claude plugin marketplace on claude.com under the name Elastic. Its listing describes it in one line: "Elastic plugin for Claude - skills, MCP servers, and a telemetry mod for building with the Elastic stack."